Fatima Kumar manages vendor projects at a construction firm where all `proj-*` channels are meant to run Claude on in-house runners. One of them, `proj-bridge`, is shared with a supplier, and she assumes it follows the same setup because its name fits.

It doesn't. A Claude Tag channel rule sets a self-hosted environment for channels matching a name pattern, but three kinds of conversation skip it:

- Slack Connect channels, which are shared with another company
- Direct messages and group DMs
- Channels where a guest is present and Claude therefore runs with channel-only access

Claude posts no notice when it passes over the rule, so no message from Claude will tell Fatima. The **Environment** line on the channel's **Advanced** tab can even name the rule for a Slack Connect or channel-only channel whose sessions don't use it.